# Timeline: From `make reset` to a New Preview in the Long-Horizon Coding Agent Demo

Anthropic's Long-Horizon Coding Agent Demo, the archived AWS re:Invent 2025 repository `anthropics/riv2025-long-horizon-coding-agent-demo`, builds apps from GitHub issues. Starting over follows this sequence.

**First, the reset.** One command wipes all agent state:

```bash
make reset
```

1. The `agent-runtime` branch is deleted both locally and on the remote. All generated code goes with it.
2. Every open issue carrying the `agent-building` label is closed.
3. Three SSM parameters are cleared: `/claude-code/current-issue`, `/claude-code/session-id` and `/claude-code/infra/deploy-state`.
4. The S3 buckets for screenshots and for previews are emptied.
5. CloudFront caches are invalidated so that stale content is purged.

**Next, the trigger.** A fresh build begins with a new GitHub issue and a reaction added to it. In this demo, an authorized user approves an issue by adding a reaction.

**Then, the GitHub Actions workflows.**

6. `issue-poller.yml`, which runs every 5 minutes, polls for approved issues and sorts them by votes.
7. `agent-builder.yml` acquires a lock and invokes AWS Bedrock AgentCore. The agent builds the feature, and its progress appears as commits pushed to the `agent-runtime` branch.
8. When the work is finished, the `agent-complete` label is added.
9. `deploy-preview.yml` builds the app and deploys it to CloudFront.